The usage limits that Anthropic places on each Claude API organization exist to mitigate misuse and to manage capacity on the API. They come in two forms: spend limits, which bound monthly cost, and rate limits, which bound the number of requests over a period of time. Anthropic designs them to prevent abuse of the API while keeping the impact on common customer usage patterns as small as possible.